The OAuth skill of the partner-built Zoom plugin gives guidance on choosing between Zoom's two scope types. It recommends Classic scopes (such as `meeting:write:admin`) when an app needs broad access like full meeting management, when simpler scope management is preferred, or when migrating a legacy app. It recommends Granular scopes (such as `meeting:write:meeting:admin`) when only specific permissions are needed, when implementing the principle of least privilege, or when building security-sensitive apps.